A cheaper run at unchanged accuracy was what Anthropic measured, on an earlier Claude model, after holding back the tool definitions of a public GitHub MCP server. There was one trap: when the request had no tool search tool, not a single run called any of the deferred server's tools. Include the tool search tool whenever you defer a server's toolset. The deferral itself is configured on the MCP connector of the Claude API:

```text
default_config: {defer_loading: true}
```